Some environment variables belong to Claude Code or its host, and no settings file can supply them through `env`, not even managed settings. Two messaging variables that Claude Code exports on its own fall in this category: `CLAUDE_CODE_MESSAGING_TOKEN`, disregarded from v2.1.228, and `CLAUDE_CODE_MESSAGING_SOCKET`, disregarded from v2.1.224. The identity values controlled by hosting environments are also skipped, among them `CLAUDE_CODE_ACCOUNT_UUID` and `CLAUDE_CODE_REMOTE`.